A real-estate listing generator rotated its monitoring vendor's key on Monday, and trace exports began failing with status 401. While fixing that, a teammate retyped the vendor's URL, and the error turned into status 404.

Both numbers have a likely cause in Claude API OpenTelemetry delivery. The spans go to a destination, which stores an OTLP endpoint and the request headers used to authenticate. An HTTP error with status 401 or status 403 usually traces back to a wrong authentication header, so the header needs the new key. Status 404 usually means the path is wrong in the **OTLP endpoint URL** or in the **Traces endpoint URL**, so both fields deserve a comparison with the vendor's value. To edit, open the destination in the Claude Console, change the settings, and click **Save**. The API doesn't retry deliveries that fail with 401, 403, or 404.